**Q: My understanding is that hooking Claude Cowork up to Jira just lets it look things up, and I still have to make the changes myself. Correct?**

No, connectors work in both directions. A connector plugs Claude into a system where your work already lives, such as Slack, Salesforce, Microsoft 365, Jira or your company's internal tools. That gives Claude the context to understand a task and also the ability to act on it. Once a connector is enabled, Claude can read your data and write back. In practice, Claude can update a ticket, draft a reply, post to a channel or save a file, so a Cowork task can end with the Jira ticket actually changed.